Samira's monorepo mixes six language ecosystems, and she has begun writing down every package host in case Claude Code cloud sessions need them added by hand.

The main registries are already on the default allowlist when the cloud environment uses **Limited** network access with **Allow package managers** checked, as a new one does. JavaScript hosts include registry.npmjs.org, registry.yarnpkg.com and jsr.io. Python has pypi.org and files.pythonhosted.org, Ruby has rubygems.org, and Rust has crates.io and rustup.rs. Go is served by proxy.golang.org and sum.golang.org, while JVM builds can reach repo1.maven.org, maven.google.com, services.gradle.org and plugins.gradle.org.

One caution concerns Go: `go get` can still fail for a particular module even though those hosts are allowed. Organizations with the unified HIPAA configuration applied should check its network rules for their reachable domains.